**Q: We already pay for everything through Google Cloud. Is there a way to run Claude Code on the actual Anthropic API but bill it to our Google project?**

Yes. The offering is called Claude Models on Google Cloud (Anthropic managed). It is the Claude API, operated by Anthropic, but you reach it through your own Google Cloud project, so it uses Google Cloud credentials, IAM, and Marketplace billing.

For Claude Code (v2.1.307 or later), you sign in to Google Cloud and set three environment variables: `CLAUDE_CODE_USE_ANTHROPIC_GOOGLE_CLOUD`, `ANTHROPIC_GOOGLE_CLOUD_PROJECT`, and `ANTHROPIC_GOOGLE_CLOUD_WORKSPACE_ID`. The offering also works in the **Code** tab of the Claude Desktop app, which has its own separate setup guide.